Model support for turning off thinking on Claude Platform, which yields an answer with no up-front thinking, breaks down by family:

- Sonnet: `claude-sonnet-5-5`, `claude-sonnet-5`, `claude-sonnet-4-6`
- Haiku: `claude-haiku-5-5`, `claude-haiku-4-5-20251001`
- Opus: `claude-opus-5`, `claude-opus-4-8`, `claude-opus-4-7`, `claude-opus-4-6`, `claude-opus-4-5-20251101`

Three entries have stated conditions. Claude Sonnet 5.5 takes `between_tools`, Claude Haiku 5.5 and Claude Opus 5 take `disabled`, and each of the three requires `high` effort or lower.